The first reporting prompt printed in the Claude Code ROI guide is a simplified example, and the sample report shown there is not the whole report. Readers who want the full prompt, with every metric and the detailed instructions, find it in `report-generation-prompt.md`. Those who want to see an entire generated report open `sample-report-output.md`. Both files belong to the anthropics/claude-code-monitoring-guide repository on GitHub.